**Q: I grepped our repo for `thread` and found nothing, so we aren't using message threads on the Claude API, right?**

Not necessarily. A message thread is the Claude API feature that lets each call after a conversation's first send only its new messages, and it is requested through the `thread` field. An SDK helper or a tool runner can add that field itself, so your application code may never mention it while your requests carry it.

Searching the code can't settle the question. Capture a request as it is actually sent and look for `thread` there. Do this before you plan any work on threads as a latency fix, because the feature may already be on.